Omar builds an admin dashboard that shows, right after a rule is saved, which tokens it accepts and whose identity they take on. His type definitions still treat two nested objects as untyped blobs.

Both objects come from the Claude API's Create Federation Rule response (`POST /v1/organizations/federation_rules`), where a federation rule binds an external OIDC identity to Anthropic. Their shapes, with placeholder values:

```json
"match": {
  "audience": "audience",
  "claims": {"foo": "string"},
  "condition": "condition",
  "subject_prefix": "subject_prefix"
},
"target": {
  "service_account_id": "svac_01SDCCSbTxrXDpWc1phhtcfK",
  "type": "service_account",
  "service_account_name": "service_account_name"
}
```

`match` has four fields, `audience`, `claims`, `condition` and `subject_prefix`, which state the conditions a verified JWT must satisfy; all populated fields must pass. `target` has three: `service_account_id`, `type` and `service_account_name`, the display name at read time. Omar's code should check `target.type` before reading the other target fields.